**Q: Our long sessions on self-hosted Managed Agents are hitting the event read limit. I was going to set `limits.max_event_read_bytes` to something huge and move on. Any catch?**

There is one: raising only that setting can make the server run out of memory. On a self-hosted Claude Managed Agents server, `limits.max_event_read_bytes` governs how many bytes of one thread's events get read into memory, so a higher number needs memory behind it.

For longer sessions, raise the container's memory limit instead. With the setting at its default of `0`, the server derives the read limit from that memory limit. A container limited to 6 GiB gets a read limit of 1 GiB, and one limited to 10 GiB gets 2 GiB. The `event read limit` line in the startup log confirms the value in effect.